To log all requests, Claude Code switched from `DEBUG=true`, which was removed, to `ANTHROPIC_LOG=debug`. Bedrock users had a second change to handle in that release, marked as breaking: where an ARN given to `ANTHROPIC_MODEL` or `ANTHROPIC_SMALL_FAST_MODEL` held the escaped slash `%2F`, a plain `/` should be specified. The release with both changes is version 0.2.125.